**Q: My understanding is that the AirOps plugin for Claude only has one tool for Brand Kits and nothing for personas or topics. Have I got that right?**

No, the plugin offers more than that. Its listing in the Claude marketplace shows three tools with Brand Kits in their names: `list_brand_kits`, `get_brand_kit` and `list_brand_kit_competitors`. A fourth tool, `list_workspaces`, covers AirOps workspaces. Personas and topics each have a tool as well, named `list_personas` and `list_topics`. These six make up half of the twelve tools in the AirOps listing, which describes the plugin as a way to access your workspaces, Brand Kits and AEO analytics.